**"A safety check separate from auto mode blocked this request"**

A Claude Code auto mode denial containing `a safety check separate from auto mode blocked this request because of earlier conversation content` is not a decision about your action. Content already in the conversation triggered a safety filter on the API when auto mode sent the conversation to its classifier model. Retrying will not help, because the same content triggers the filter again. In an interactive session, switch to a different permission mode so that you can approve the action when prompted. You can also start a fresh conversation without the triggering content.